While Claude Code works through a long test fix, Bogdan, an open-source maintainer, thinks of follow-up requests. He jots them on sticky notes because he doesn't want to disturb the job in progress.

In Claude Code v2.1.247 or later, the `chat:queueSubmit` action covers this. Its default shortcut is Ctrl+X Enter in the `Chat` context, the main chat input area. It submits the message marked to wait its turn: while Claude is working, Claude Code queues the message and never interrupts the turn.

It differs from `chat:submit`, the action on plain Enter, in another way as well. `chat:queueSubmit` submits the draft even while an autocomplete suggestion is highlighted. Bogdan types his follow-up, presses Ctrl+X and then Enter, and leaves the current turn running.